A food-truck menu writer has two modes in its Java backend, one that waits for Claude's full reply and one that streams it. The developer wants one deliberately broken request, with no conversation in it, to test how both modes handle a rejection from the Claude API.

The Anthropic Java SDK can build that request with `JsonMissing.of()`, a marker that forcibly omits a required body parameter:

```java
MessageCreateParams params = MessageCreateParams.builder()
    .maxTokens(1024L)
    .model(Model.CLAUDE_OPUS_5_6)
    .messages(JsonMissing.of())
    .build();
```

The two methods treat these params differently. With `client.messages().create(params)`, the error comes from the Claude API. With `createStreaming()`, omitting `messages` makes the method throw an exception. The request is therefore suited to testing an API rejection in the non-streaming mode, and the streaming mode needs its own expectation. Dropping `model` or `maxTokens` is no alternative, since both methods throw when either of those is omitted.